Security posture in the Compliance API does not cover Claude Console organizations or organizations on any plan other than Claude Enterprise. For those organizations, the Activity Feed records no Security posture activities, so there are no attestation events to collect. The Security posture endpoint, which otherwise returns current results for Anthropic's recommended security controls, returns 404 for them. Security posture itself is the page in claude.ai Organization settings headed Security Center.